When a workspace on the Claude API has a rate-limit override and the organization has its own limit, enforcement uses whichever is lower. An administrator who enters a workspace value above the organization's will have that number saved, yet the workspace remains bound by the organization limit and gains no capacity beyond it. This rule governs values written with `POST /v1/organizations/workspaces/{workspace_id}/rate_limits/{rate_limit_id}`, the beta endpoint called Set Workspace Rate Limits.